The message hierarchy in the campaign-plan skill of Anthropic's marketing plugin orders campaign messaging as four numbered audience questions. First comes "Why should I care?", which addresses the pain point or opportunity. Second is "What is the solution?", which positions the offering. Third, "Why you?" differentiates the offering from alternatives. The fourth and final question, "What should I do?", is the call to action.